Another account on an SSH host or in WSL may find that it can't read a file that Claude created during a Code session. A likely reason is the umask, which restricts permissions on new files: where the login shell's umask is stricter, Claude's new files follow it. This rule for SSH and WSL file creation arrived with Claude Desktop v6.28899.2 on 2026-11-19.